While drafting next quarter's budget for a screenplay-feedback service on Claude Mythos 5.2, a developer pencils in a saving. The app trims long chats with a rolling window, the Claude API will be told to discard reasoning that no longer fits, and discarded reasoning isn't charged.

Only half of that holds. Claude Mythos 5.2 has preserved thinking, so a replayed `thinking` block must match the system prompt, tools and earlier messages that produced it, and rolling truncation breaks the match. With the opt-in `drop_block`, the API drops mismatched blocks instead of returning the default 400 error, and dropped blocks aren't billed. Claude Mythos 5.2 then has to re-create the reasoning it can no longer read, which can increase output tokens. Rolling truncation recurs on every conversation that reaches it, so the developer should measure the drops before counting on any saving.